**Q: I'd like to know what I'll get back before I bring this to my team. If Claude works through the Zoom plugin's skill for choosing a Zoom product, what should the answer contain?**

The skill is plan-zoom-product, from the partner-built Zoom plugin in the anthropics/knowledge-work-plugins GitHub repository, and it defines an output with five parts:

1. The recommended Zoom surface, which is the product or interface to build on, such as the REST API or the Zoom Apps SDK.
2. The supporting components required.
3. Key tradeoffs and constraints.
4. A suggested implementation sequence.
5. Relevant skill links for the next step.

The first two parts say what to build with, the third covers the tradeoffs and constraints, and the last two cover how to proceed.